**Choosing where the session-starting step runs**

At a robotics startup, Fatima designs the delivery pipeline. All of her build workers are disposable containers, and she would like the step that starts Claude Code test sessions to run under an identity that belongs to no person.

Ephemeral CI runners have no long-lived token for creating Claude Code cloud sessions today, because the scope for cloud-session control is capped at 30 days. The supported route for testing a self-hosted environment (public beta on Team and Enterprise plans) is to run `claude -p` from a long-lived CI host. On that host Fatima runs `claude auth login` interactively with a dedicated user account for automation and repeats it before the login's earliest end date.

If her team needs a machine-identity path that isn't bound to a human account, the step to take is contacting their Anthropic account team.